**Trimming old tool results from long commerce-agents conversations**

A long conversation with the anthropics/commerce-agents shopping agent can have its older tool results dropped from what the API works with, while the host keeps its stored list of messages intact. The clearing happens on the server, as context editing applied to the API's own copy, and the runtime requests it with every model call. In `shopping_agent_runtime`, this occurs only when `clear_tool_results_above_tokens` has been set.